**Version history as an agent's memory**

A freelancer has Claude refactoring a restaurant ordering system across a week of sessions. As a safety net he copies the project into folders named backup1, backup2 and so on, then types a summary of recent changes for each new session.

Git replaces both habits. Anthropic's prompting guidance recommends using git for state tracking in long agent tasks because it supplies two things: a log of what has been done, and checkpoints that can be restored. Claude's latest models perform especially well at using git to track state across multiple sessions.

In practice, the freelancer asks Claude to track its work in git. At the start of a fresh context window, where Claude has none of the earlier conversation, he tells it to review the git logs. The commits provide both the history and the restore points.